Tomás runs a bakery and has never written code. He wants Claude to turn customers' cake requests into order sheets the same way each time, but he worries that this takes programming. A custom skill fits the job: a folder with a `SKILL.md` file that Claude loads when a task matches its description.

After the frontmatter, the short block at the top that holds the skill's `name` and `description`, the file is ordinary text. Markdown, the lightweight markup many note-taking apps use, can add headings, lists, and bold, but plain paragraphs work too.

Four kinds of content are useful to include: step-by-step procedures, examples of inputs and outputs, templates or formatting requirements, and edge cases to handle. Tomás writes the steps for reading a request, one sample message with its finished sheet, the sheet's layout, and what to do when a customer gives no pickup date.